Kofi, who runs IT for a regional nonprofit, is hunting for the failed requests behind a fundraiser's broken link between Claude and Outlook. He narrows the Microsoft Entra sign-in logs to one Claude app and finds nothing, then narrows by resource and gets an incomplete list.

Blocked requests from Claude's Microsoft 365 connector can be logged under either of two application names: **M365 MCP Server for Claude** or **M365 MCP Client for Claude**. Filtering on one can miss entries recorded under the other, so filtering by the affected member is more reliable than filtering by application. Filtering by resource should be avoided because it hides some of the rows.

Kofi should clear both filters, stay on the User sign-ins (non-interactive) tab, and filter by the fundraiser's account. A failed entry's Conditional Access tab then names the blocking policy.